**Hi! Still learning Claude Tag. I figured attaching a plugin to a Bundle takes some extra plugin permission, since plugins can execute things. Which one do I request?**

There's no extra one. In the beta Claude Tag API for Claude Enterprise organizations, `write:claude_tag` on an Enterprise Admin API key is enough to add a plugin to a Bundle, which gives Claude tools in Slack. The `read:plugins` scope serves to find your organization's plugin IDs.

You're right about execution: an added plugin's hooks and MCP servers run in sessions that use the Bundle, so limit who holds such a key. This Python update replaces the Bundle's whole list, keeping the first plugin and adding the second:

```python
client = anthropic.Anthropic()

result = client.beta.organization.claude_tag.bundles.plugins.update(
    "capp_011CZkZjLP1cWxj5EtMmdgbq",
    plugin_ids=["plugin_01Hq3vX8kZcN2mB7pR4tY9wL", "plugin_01Mr2wP7sU3aJ8vX5cY6nS9t"],
)
```